# Decision Guide: Setting Fallback Speed for Claude Fast Mode Requests

A Claude API request with `speed: "fast"` uses fast mode. If it is refused, another model can take over in three ways, and each handles `speed` differently. A fallback *entry* below means one model in your fallback list.

**Is the API doing the fallback (server-side)?** You may not need to set anything. An attempt runs and bills as fast when the request asked for fast and you have fast mode on that model. It runs at standard speed when you don't, or when that model's fast mode rate limit is reached. Put `speed` on an entry only to override this.

**Are you using `fallbacks: "default"`?** Then per-entry speed is unavailable. Switch to a named list of models if the speed of each attempt matters to you.

**Is SDK middleware doing the fallback (client-side)?** Give each entry a `null` speed. `"standard"` is the wrong value here; `null` strips `speed` from the retry, which then runs at standard speed.

**Are you writing the retry yourself?** Delete `speed` from the request to get standard speed. Retain it only if you have fast mode on the fallback model, and send any beta that it needs. Direction matters when the retry uses a credit token: the token stays valid when you remove `speed` and does not when you add it.

| Method | To get standard speed |
| --- | --- |
| Server-side | Name the model and set `"standard"` on its entry |
| Client-side middleware | Set `null` on each entry |
| Your own retry | Delete `speed` |